A beekeeping co-op's volunteer programmer is building a tool that turns hive-inspection jottings into clean log entries. He sees a sample model name ending in digits, assumes they are the date of the request, and writes code that appends today's date on every call.

Those digits belong to the model. On the Claude API, `claude-haiku-4-5-20251001` is a dated model ID, and `20251001` is the date of the snapshot, the fixed version of Claude Haiku 4.5 that the ID identifies. The eight digits follow the minor version in year, month, day order:

```text
claude-{name}-{major}-{minor}-{YYYYMMDD}
```

He should store the whole ID as a constant and delete the date-appending code. The dated pattern applies only to models before the Claude 4.6 generation. Should the co-op adopt a later model such as `claude-sonnet-4-6`, its ID contains no date at all.